**Summary timing under `display: "summarized"`**

`display: "summarized"` produces thinking summaries, and the moment they arrive depends on the model. Claude Opus 5.5 streams each summary while the reasoning is under way. Claude Opus 5.6 holds each one until the reasoning has ended, although the remainder of its response streams as before. Clients that stream from Claude Opus 5.6 should be updated to show progress and avoid timing out in the meantime.